**Building an MCP server's UI with a coding agent**

If you want an AI coding agent to help add interactive UI to your MCP server for display in Claude, you can give it skills written for that work. You are not limited to Claude Code, because any agent with support for the Agent Skills standard can use them. Look in the modelcontextprotocol/ext-apps repository under `plugins/mcp-apps`, which holds the MCP Apps skills.